A postdoc in plant biology is about to upload a half-finished grant draft and a table of unpublished results to get help with both. He pauses over one question: will this material be used to train the AI?

For groups on the Claude Team plan for scientists, Anthropic's discounted plan for academic and nonprofit researchers, Anthropic's answer is no. It states that Claude does not train on users' conversations, uploaded files, or research data, and that unpublished findings, grant drafts, and proprietary datasets stay private. Both his draft and his results fall within that statement.

How long data is kept is handled separately. Admins can configure data retention policies for their team, so the postdoc would ask his lab's admin what the group has set.